**Keeping agent files on Azure**

An account name and a container name tell a self-hosted Claude Managed Agents server on Kubernetes where to put file contents in Azure Blob Storage. Access comes from assigning Storage Blob Data Contributor to the server's workload identity. In this sample for the Files API, a preview feature, the account is `acmecmafiles` and the container is `files`, both set at `server.config.files.store` with the `azure` backend:

```yaml
store:
  backend: azure
  azure: {account: acmecmafiles, container: files}
```